**Q: I manage a handful of commercial properties and spend hours digging through lease PDFs for rent increases and deadlines. Is there anything in the Claude marketplace built for that?**

Yes. CREparser Lease Abstraction is a plugin listed in the Claude marketplace for commercial real estate leases. According to its listing, it abstracts a lease, which means pulling the important content out of the full document, into four kinds of output: key terms, rent schedules, critical dates and risk flags. The listing also says that every term is linked to its highlighted clause in the PDF, so each extracted item points back to the lease language it came from.